**New to the Claude Plugins API. What comes back after I upload a plugin version, and which fields can be empty?**

Create Plugin Version (`POST /v1/organizations/plugins/{plugin_id}/versions`, for Claude Enterprise organizations) returns a `PluginVersion` object. Four fields are plain strings: `type` (always `plugin_version`), `id`, `plugin_id` and `created_at` (RFC 3339).

The rest can be null:

- `components`, what the version contains, is null when not enumerated.
- `content_scan` is null when the version hasn't been scanned.
- `created_by`, the uploader, is null when not recorded.
- `description` and `display_name` are null when the manifest declares none.
- `manifest_version` is the manifest's version, normalized for display.
- `release_notes` is null when none were supplied.
- `reach`, how far the version reaches, is `remote`, `privileged`, `contained` or null.